The largest realized result, whether a gain or a loss, sits at the top of the table of costed assets, because the sort key is the absolute value of realized profit and loss (P&L) in descending order. Color coding separates the two directions: green/+ for gains and red/- for losses. Each row shows Asset, Wallet, Holdings, Cost Basis ($) and Realized P&L ($). Claude receives this layout from tres-cost-basis, the cost basis management skill in the TRES Finance plugin for Claude Code.